Nadia is modelling customer follow-ups in the email agent demo (anthropics/claude-agent-sdk-demos repository). Her first draft nests threads inside contacts inside accounts, edits fields in place, has no types and starts out empty.

The demo's UI State and Components System recommends four habits for designing state. Keep it flat instead of deeply nested. Update immutably, always replacing the entire state object. Define TypeScript interfaces for it. Always supply sensible defaults as the initial state. A template that follows the advice looks like this:

```typescript
import type { UIStateTemplate } from '../types';

interface MyState {
  items: Array<{ id: string; name: string }>;
  count: number;
}

export const config: UIStateTemplate<MyState> = {
  id: 'my_state',
  name: 'My State',
  description: 'Follow-ups to send',
  initialState: { items: [], count: 0 }
};
```

To change it, Nadia builds a complete new object and passes it to `context.uiState.set`.